Searching for a second switch has cost the developer of a genealogy app an afternoon. Her agent already runs on Claude Managed Agents, and she now wants it to discuss family trees while slow archive lookups continue. She assumes that such a capability needs an extra opt-in header with its own name and date.

The capability is async tools, in beta on select models such as Claude Opus 5.5. It has a single required beta header, `managed-agents-2026-04-01`, and no separate async-specific header is listed. A beta header gives access to features before they become part of the standard API.

What turns the feature on is a field set when the session is created:

```json
{"async_tools": {"type": "enabled"}}
```

She keeps the one header, adds that field, and checks that her client answers each tool call that waits on it when its event arrives.